One helper function creates the sandboxes for every agent at an e-learning company, and it passes only a name and a type. The developer assumes that saying nothing about the network means a locked-down default. In Claude Managed Agents (beta), that assumption is unsafe: an environment create request that omits `networking` (C#, Go: `Networking`) might get `unrestricted`. Set `networking` in every create request.

For a cloud environment, choose `limited` and put only the hosts the agent needs in `allowed_hosts` (Java, PHP: `allowedHosts`; C#, Go: `AllowedHosts`). The company's quiz-writing agent needs one host, so the Python SDK call becomes:

```python
environment = client.beta.environments.create(
    name="quiz-writer",
    config={
        "type": "cloud",
        "networking": {
            "type": "limited",
            "allowed_hosts": ["courses.example.com"],
        },
    },
)
```

On Amazon Bedrock, some Managed Agents security settings are unavailable or have other defaults.